**How do I register my first app tool after `connect()` without the capability error?**

*My MCP App view only registers a tool for Claude once a document loads, which happens after connecting. The SDK throws `Client does not support tool capability`.*

The MCP Apps SDK throws that error because your `App` declared no `tools` capability. One fix is to call `app.registerTool` before `connect()`, so that the view declares the capability when it connects. The other is to declare it yourself by passing `{ tools: { listChanged: true } }` as the second argument to the `App` constructor, which suits your late registration. In TypeScript:

```ts
import { App } from "@modelcontextprotocol/ext-apps";

const app = new App(
  { name: "Shopping list", version: "1.0.0" },
  { tools: { listChanged: true } }
);
```